Noor reviews every edit to her team's notes for Claude. She wants each proposal to show where it goes, exactly what changes, and the reason for it.

The update guidelines of the claude-md-improver skill, in Anthropic's CLAUDE.md Management plugin, present each suggested CLAUDE.md change in those three steps. First, identify the file and section:

```
File: ./CLAUDE.md
Section: Commands (new section after ## Architecture)
```

Second, show the change as a diff, with added lines marked `+`:

```diff
 ## Architecture
 ...

+## Commands
+
+| Command | Purpose |
+|---|---|
+| `npm run dev` | Dev server with HMR |
+| `npm run build` | Production build |
+| `npm test` | Run test suite |
```

Third, explain why in a note beginning "Why this helps:". The sample note says the build commands weren't documented and that the addition saves future sessions from needing to inspect `package.json`.